A script that installs, uninstalls, or updates Claude Code plugins can detect that the command was refused over an unreadable record in `installed_plugins.json`. Pass `--json` to `claude plugin install`, `claude plugin uninstall`, or `claude plugin update` and read the result line. Its `message` holds the usual wording about a record that this version of Claude Code cannot read, and the code to match on is `failureCode: "install_records_unreadable"`.